**Moving forward and backward through Managed Agents sessions**

Paging through sessions in the Managed Agents beta works in both directions and relies on opaque cursors. After one call to the Claude API's `GET /v1/sessions` (List Sessions), take `next_page` from the response to reach the following results, or `prev_page` to return to the earlier ones. Either cursor is sent back through the same query parameter, `page`. A null `next_page` marks the end of the results, and a null `prev_page` marks the first page.

```
GET /v1/sessions?page=page_MjAyNS0wNS0xM1QwMDowMDowMFo=
```